**Recipe: sizing `max_tokens` for Claude Opus 5.6**

Claude Opus 5.6 is meant for long-running agentic coding and knowledge work. Two request settings must be chosen together: effort, which influences how many tokens the model spends, and `max_tokens`, the output limit.

**Step 1. Fix the effort level.** All five levels are available. Set `medium` explicitly, then test others on your own tasks. Choose `low` where quality holds, and a higher level where the quality gain justifies the cost.

**Step 2. Don't use effort as the ceiling.** Effort is a behavioral signal and not a strict token budget. Even at lower levels Claude thinks on problems that are hard enough, though less than at higher levels. At the top, `max` places no constraint on token spending other than the output token limit. That level exists for the deepest possible reasoning and most thorough analysis, on Claude 4.7 and later models plus Claude Mythos Preview, Claude Opus 4.6 and Claude Sonnet 4.6.

**Step 3. Count the tokens you can't see.** On Claude Opus 5.6, thinking counts toward `max_tokens` even if its content isn't returned, so leave room for it. The field is `maxTokens` in the Java and PHP SDKs and `MaxTokens` in C# and Go. Claude Fable 5.2 and Claude Mythos 5.2 likewise treat it as a hard limit on thinking plus response text, to be set large at `high` effort and above.

**Step 4. Pick the number.**

| Work on Claude Opus 5.6 | `max_tokens` |
| --- | --- |
| Agentic coding | 128,000, the model's maximum |
| Other work at `xhigh` or `max` effort | Start at 64,000 |

**Step 5. Stream.** With limits this large, stream the response.